Some Model Context Protocol (MCP) servers hand work to a queue or another background system and only later get confirmation that the task was created. Holding up the initial request/response cycle until then is unnecessary under the Tasks design. Such a server acknowledges the request right away, waits for the background system to confirm, and then tells the client. SEP-1686, the proposal dated 2025-10-20 and kept as a historical record of experimental tasks, calls this fire-and-forget processing, and the message that makes it work is `notifications/tasks/created`.